**Does the description on a custom Claude skill matter? I thought it was just a label for humans browsing the list.**

It matters a great deal, because Claude relies on it. The description tells Claude when to invoke the skill, so write one that is clear and specific. A line like "brand stuff" gives Claude little to match against a request, while "Apply our brand guidelines when creating presentations" states the situation the skill is for.

This is also a standard troubleshooting step. If Claude isn't using a custom skill, verify it's toggled on in Customize > Skills, then check that its description field clearly explains when it should be used.